**Two briefs for the reviser in the math-olympiad skill**

When a verifier in the math-olympiad skill (anthropics/claude-plugins-official) finds a hole in a proof, step 6 launches a reviser agent. The reviser gets the cleaned solution and the hole report, never the solver's original thinking. Up to 3 revise cycles may run before the vote is repeated on the revised proof. The brief it receives depends on which check fired.

**The standard brief** reads:

```
A verifier found this issue in the proof:
[hole report]

Fix the proof. If the hole is fundamental (the approach doesn't work), say so and return **Verdict: no confident solution** with what partial progress remains.

For any step you cannot fully close, mark it inline: [GAP: specific description of what remains]. Gaps in the proof text, not in a separate list — they're greppable and the next reviser knows exactly where to look.
```

This prompt asks for a repair, permits an abstention with partial progress, and keeps each open gap beside the step it concerns.

**The stronger brief** applies when pattern #40 fired. That verifier pattern targets a step that is a "one-line lemma". The verifier extracts the lemma's general form, looks for a 2×2 counterexample, and, if the general form is false, seeks the special structure that saves this particular instance. The reviser then receives the Adversarial Brief template from §7 of `references/adversarial_prompts.md`. It forces a binary: "the general lemma is obviously false (here's a 2×2 counterexample) — so either find what's special about THIS case, or find where the proof breaks." The answer "looks fine" is not available under it.